**How to look up the import and upload endpoints for Zoom Docs**

These steps find the Zoom Docs API operations for importing a file, using the Zoom plugin in Anthropic's knowledge-work-plugins GitHub repository.

1. Open the reference. The plugin lives under `partner-built/zoom-plugin`, and its rest-api skill includes `zoom-docs.md`, an endpoint inventory for the Zoom Docs API. It mirrors Zoom's official API Hub OpenAPI document, which is at https://developers.zoom.us/api-hub/zoom-docs/methods/endpoints.json.

2. Read the Import tag. A tag is a group of related operations, and this one has two. POST `/docs/imports` creates a new file by import and carries the operation ID `Createanewfilebyimport`. GET `/docs/imports/{importId}/status` returns the status of a file import under the ID `Getdocsfileimportstatus`.

3. Read the File Uploads tag as well. Its only operation is POST `/docs/file_uploads`, named `Uploadfilefordocsimportorattachments`, which creates a file upload for docs import or attachments.

4. Note the three calls together:

```
POST /docs/file_uploads
POST /docs/imports
GET  /docs/imports/{importId}/status
```

5. Confirm the scopes before implementation. The endpoint tables in `zoom-docs.md` give method, path, summary and operation ID, but not scope names. The Zoom Docs API defines its scope names operation by operation, and they are frequently granular, so the reference directs developers to the Zoom API Hub operation page for the exact scopes. Check that page for every operation that the integration will call.